**Q: What do people tend to forget about the part after a Zoom meeting ends when they build a bot?**

According to the `/build-zoom-bot` skill, they forget storage and retries. The skill is part of the partner-built Zoom plugin for Claude in Anthropic's `anthropics/knowledge-work-plugins` repository, and its list of common mistakes includes "Forgetting post-meeting storage and retry behavior." A Zoom bot project should therefore plan where the bot's output is kept once the meeting is over and how retries are handled. The skill's coverage includes storage, post-processing, and event flow design. Its other two listed mistakes are treating batch transcription and live media as one workflow, and designing the bot before defining join authority and the auth model.